Filling in a blank thinking block with extra text accomplishes nothing in the Claude API: the added text is ignored when the block is sent back. Incomplete reasoning is tolerated too. If Claude's thinking was cut short by the output limit, `max_tokens`, the partial thinking block can stay in the history and is accepted as long as a `user` message follows it.